Priya, a freelance developer, is building a tutoring site where students join a video lesson without leaving the page. She opens an empty `.env` file and wonders which settings she needs. The Zoom plugin, kept in the partner-built folder of Anthropic's knowledge-work-plugins GitHub repository, answers this in its meeting-sdk skill, whose environment-variables reference names six standard `.env` keys for Zoom Meeting SDK apps:

```
ZOOM_SDK_KEY
ZOOM_SDK_SECRET
ZOOM_MEETING_NUMBER
ZOOM_MEETING_PASSWORD
ZOOM_ROLE
ZOOM_ZAK
```

The first two are always required and come from the app's credentials. The meeting number is needed per flow, the password and role are conditional, and `ZOOM_ZAK` applies to host flows only. Priya can list all six and then fill in the ones that her join flow uses.